**Q: `invoke_agent.py` in Anthropic's riv2025-long-horizon-coding-agent-demo prints a bytes-versus-str warning. So my session never started?**

No, the warning says nothing about whether the session started. The LEARNINGS.md file of this archived repository, built for the AWS re:Invent 2025 demo, records that the streaming response parser threw this message when calling `invoke_agent_runtime`:

```
Warning: Error processing response stream: a bytes-like object is required, not 'str'
```

LEARNINGS.md attributes it to a bug in the boto3 streaming event handler, a mismatch between bytes and str. The invocation still returns HTTP 200, and the AWS Bedrock AgentCore container runs asynchronously. The file classes the error as cosmetic and describes the warning as "misleading but harmless."